Self-preference affects the choice of judge when a Claude API eval is graded by a language model. A judge that shares a model family with a model under test tends to favour outputs that look like its own. The exact model being evaluated should therefore not grade itself. For close calls, two options deserve consideration: a judge from a different family, or a small jury of judges.